**I'm new to Anthropic's Small Business plugin. If step one of a command produces a number that step two measures differently, I assume Claude is supposed to drop it rather than hand it over. Right?**

Not quite. The plugin's chain-seams guide, which covers the joins between skills in a multi-step command, has the value cross either way. Before passing anything across, Claude is told to ask what the value measured and whether the receiving skill measures the same thing. If the two don't match, the value travels "as labelled context, never as an input to arithmetic." In the guide's example, whole-company QuickBooks revenue of USD 971,794 can be mentioned beside Shopify's USD 23,653, but ad return is computed against the online figure only.